An Access Transparency event with no `user_profile_id` can still fail verification on an old verifier. Once the transparency log (beta) starts writing leaf version `0x02`, it writes every new entry under that version whether or not the optional field is present. A release that rebuilds only `0x01` flags each such event as a failure and exits with status `1`, while `0x01` leaves go on passing. The remedy is `axt-verify` `v0.2.0` or later, run against the `--state` file you already have: the failures clear, and append-only checking picks up where the previous run stopped.